**Q: I've wired up audio in the Zoom Windows Meeting SDK. A colleague says every other controller follows the same recipe. Is she right?**

She is, according to the partner-built Zoom plugin's guide in Anthropic's knowledge-work-plugins repository, which says its "Universal Formula" works for all 35+ controllers. The formula has five steps, with `[Feature]` standing for the feature's name:

1. Read the header file to find `I[Feature]Controller` and `I[Feature]Event`.
2. Implement an event listener that inherits `I[Feature]Event` and implements all its methods.
3. Get the controller with `meetingService->Get[Feature]Controller()`.
4. Register the listener with `controller->SetEvent(new YourListener())`.
5. Use the feature by calling controller methods.

The controller carries the actions and queries, and the event interface carries the callbacks.